# Architecture memo: three Claude models in one developer tool

The tool has three stages with different demands, and each gets its own model.

**Stage 1: labeling incoming issues.** Volume is high and users are waiting, so this goes to Claude Haiku 5.5. Of Claude Fable 5.2, Opus 5.6, Sonnet 5.6 and Haiku 5.5, it has the lowest price (from $0.10 input and $0.50 output per million tokens) and the latency rating Fastest. It offers a 1M-token context window, 128K max output, `medium` default effort and adaptive thinking, which on this model is not marked as always on. Its knowledge cutoff is June 2026.

**Stage 2: interactive review comments.** Claude Sonnet 5.6 is rated Fast and costs $2 input and $10 output, half of Opus 5.6. Choosing it over Opus 5.6 changes nothing in context (1M), max output (128K), thinking (adaptive, always on), default effort (`medium`) or reliable knowledge cutoff (October 2026).

**Stage 3: repository-wide changes.** Large-scale refactoring and multihour autonomous coding agents are typical uses of Claude Opus 5.6, along with complex systems engineering, computer use and vision-heavy workflows. It reads text and images, so screenshots attached to an issue can go in the prompt, and it answers in text. The price is $4 input and $20 output, and latency is rated Moderate.

**Risk: reading too much into the ratings.** Fastest, Fast and Moderate rank the models against the current lineup. They are not durations. Actual response time moves with prompt length, output length and thinking effort, so we will time each stage with its real prompts before setting targets.